**A session-long grant also covers the main conversation**

Permission in your main Claude Code conversation can come from a prompt that a subagent raised. Any answer that outlasts one tool call, for instance allowing something for the remainder of the session, takes effect session-wide rather than for the requester alone. Keep this in mind when responding to prompts from background subagents, the concurrently running assistants whose requests all appear in the main session.